Some Claude Code plugins stay current without any setup because their marketplace starts with auto-update enabled. Two groups get that default: marketplaces added from claude.ai, and marketplaces with an official name, such as `claude-plugins-official`. An official name doesn't always mean automatic updates, though, because `first-party-plugins` and `knowledge-work-plugins` are left out of the on-by-default group.